**`call_tool` in a Python MCP client class**

`call_tool` is the async method that executes a tool on an MCP server in the custom client class of the Claude Academy course "Claude with Amazon Bedrock". It takes the tool's name as a string and its input parameters as a dictionary, passes both to `call_tool()` on the MCP Python SDK client session (the connection to the server), and returns `types.CallToolResult | None`.

```python
async def call_tool(
    self, tool_name: str, tool_input: dict
) -> types.CallToolResult | None:
    return await self.session().call_tool(tool_name, tool_input)
```